**Code review: a project skill checked against Claude Code 2.1.340**

A teammate submitted these instructions as the body of a project skill. The skill is used in a scheduled run in accept edits mode, and some teammates also run it on Windows or in auto mode.

```text
1. Run: ls C:\\work\\reports
2. Run: mv report.md archive/
3. Use the Playwright MCP server to click "Publish".
```

Each comment cites a change from Claude Code 2.1.340 (December 8, 2026).

**Line 1.** On Windows, that release changed how Bash commands treat backslashes so that they match Git Bash. Skills and instructions should be checked for commands with two backslashes in a row, and this path has two such pairs. Please test it on Windows.

**Line 2.** Accept edits mode was changed to ask before every `mv`. Headless, background and scheduled runs in that mode need an allow rule, so the scheduled run requires one such as:

```text
Bash(mv *)
```

**Line 3.** An allow rule does not guarantee this click in auto mode. The release changed auto mode to block browser and simulator actions from MCP servers, Playwright clicks among them, when its safety check flags them, even if a rule allows them.

**File size.** Watch the frontmatter, the block at the top of the skill's file. Version 2.1.340 stopped skills, commands and agents from a project or plugin from loading when their frontmatter is over 64 KB. If the skill fails to load for that reason, `/status` names the file.